**Recipe: caching a long style guide for a PHP editing tool**

*Goal.* An editing tool sends the same long style guide to Claude Opus 5.6 with every paragraph that it checks. Prompt caching in the Claude API suits this repeated content, and the Anthropic PHP SDK switches it on through a marker named `cacheControl`.

*Step 1: turn the system prompt into blocks.* Pass `system:` an array of text blocks. Array shapes with camelCase keys are the idiomatic way to write them in this SDK.

*Step 2: mark the last block.*

```php
$message = $client->messages->create(
    model: 'claude-opus-5-6',
    maxTokens: 16000,
    system: [
        ['type' => 'text', 'text' => $styleGuide, 'cacheControl' => ['type' => 'ephemeral']],
    ],
    messages: [['role' => 'user', 'content' => $paragraph]],
);
```

*Step 3: choose the TTL, the cache's time to live.* If editors pause between paragraphs and a 1-hour TTL fits better, write the marker as `'cacheControl' => ['type' => 'ephemeral', 'ttl' => '1h']`.

*Step 4: confirm the result.* The response has a `usage` object with two fields for verifying cache hits. Print them after each call:

```php
echo "created: {$message->usage->cacheCreationInputTokens}\n";
echo "read: {$message->usage->cacheReadInputTokens}\n";
```

Send two paragraphs in a row with an unchanged `$styleGuide` and compare the numbers from both calls.

*Variation: automatic placement.* `$client->messages->create(...)` also has a top-level `cacheControl:` argument, a sibling of `model:` and `messages:`. It places the marker on the last cacheable block of the request, so the developer does not select a block by hand. The two usage fields remain the way to check for hits.